**Q: Rolling out agentic coding across a company: what order should things happen in?**

Anthropic's guide "Scaling agentic coding across your organization" (insights as of August 2025) recommends four steps:

1. Start small with a pilot group.
2. Build your internal expertise.
3. Create the infrastructure for success.
4. Scale deliberately, using hackathons and internal champions to drive adoption.

Scaling comes last in this sequence, after the pilot, the expertise, and the infrastructure. The order fits Anthropic's observation in the same guide that the organizations seeing the most success were those that built the strongest foundations rather than those that moved fastest.